A note-taking app on Claude Opus 5.5 stores conversations in a database column that silently cuts off long strings. On reload, the Claude API returns a 400 with ``Invalid `signature` in `thinking` block``, and setting `thinking.block_binding.prefix_mismatch_behavior` to `"drop_block"` under beta `thinking-binding-controls-2026-08-01` changes nothing.

The clue is the sentence that is absent. When the message continues with "The block is bound to a different conversation", the history-editing check failed, meaning the system prompt, tool list, or an earlier message changed; `"drop_block"` recovers from that. The same opening clause without that sentence means a tampered signature. That case is always a 400, regardless of the `prefix_mismatch_behavior` setting. The developer's error handling should tell the two messages apart, and for this one should look for whatever altered the block's `signature`, here the truncating column.